**My understanding was that the MCP client gets to choose whether a tool call runs as a task. Is that right?**

Not in SEP-2663, the MCP Tasks Extension proposal created 2026-04-27. The client only signals that it supports the extension. The server uses its own logic to decide whether a given `tools/call` becomes a task, meaning an asynchronous handle polled for a later result. When it chooses to create one, it immediately returns a `CreateTaskResult`, recognizable by `"resultType": "task"`:

```json
{
  "jsonrpc": "2.0",
  "id": 2,
  "result": {
    "resultType": "task",
    "taskId": "786512e2-9e0d-44bd-8f29-789f320fe840",
    "status": "working",
    "createdAt": "2025-11-25T10:30:00Z",
    "lastUpdatedAt": "2025-11-25T10:50:00Z",
    "ttlMs": 3600000,
    "pollIntervalMs": 5000
  }
}
```

The fields shown are `taskId`, `status`, `createdAt`, `lastUpdatedAt`, `ttlMs` and `pollIntervalMs`.